**Troubleshooting: a Create Workspace Member call to the Claude API fails**

*Symptom.* You tried to add a User to a Workspace with `POST /v1/organizations/workspaces/{workspace_id}/members`, and the Claude API returned an error status instead of the new member.

*First step: find the error code.* The error codes specific to Create Workspace Member are in the response body, as the value of `error.details.error_code`. Read that nested field along with the HTTP status. Two codes belong to this endpoint.

| `error.details.error_code` | HTTP status |
|---|---|
| `workspace_member_limit_exceeded` | 400 |
| `sandbox_egress_restricted` | 403 |

*If the code is `workspace_member_limit_exceeded`.* The Workspace is full: it has reached the member limit that Anthropic set for it. Although the status is 400, this code describes the number of members in the Workspace, so looking for a typo in the `user_id` or the role addresses a different problem.

*If the code is `sandbox_egress_restricted`.* This code arrives with status 403. Match on the code string to recognize it, and record both the code and the status when logging the failure.

*If neither code is present.* Create Workspace Member, like any method of the Claude API, can also return the API's general HTTP errors. The two codes in the table are therefore not a complete list of failures, and a 400 or 403 status should be attributed to one of them only after `error.details.error_code` confirms it.